Some values on a Claude Managed Agents deployment are kept out of both Terraform state and plan output, and Terraform has no way to notice when such a value is edited. Sending an updated value therefore takes two edits: the value itself and its `_wo_version` companion. Terraform 1.11 is the minimum version for setting these values. In the Anthropic Terraform provider's `anthropic_beta_deployment` resource, they are called write-only arguments.